**`env` option**

`env` sets environment variables for the subprocess that the TypeScript Agent SDK's `query()` runs, and it defaults to `process.env`. Once you set it, your object replaces the environment rather than merging with `process.env`, so spread `process.env` first to keep inherited variables like `PATH`. A settings file's `env` block can override the values you pass. Set `CLAUDE_AGENT_SDK_CLIENT_APP` to identify your app in the User-Agent header.

```typescript
options: {
  env: { ...process.env, YOUR_VAR: 'value' },
}
```